A frontend developer named Tomasz is puzzled by an ordering problem. An AI agent has pushed infrastructure code, but the website it will build needs an API address that does not exist until deployment finishes.

The archived Anthropic repository riv2025-long-horizon-coding-agent-demo handles this with a wait step. According to its onboarding guide, after pushing the CDK stack and stub handlers in Phase 2a, the agent polls `deploy-state`, a parameter in AWS SSM Parameter Store, until `status=succeeded`. The remaining phases follow in order:

- Phase 2b: read `ApiUrl` from deploy-state and implement the full Lambda handlers.
- Phase 3: create `frontend/.env` with `VITE_API_URL` and build the full frontend.
- Phase 4: write and verify tests, using Playwright for the frontend and `backend-verify.cjs` for the backend.

The frontend is therefore built after the deployed API address is known.